**`--dry-run` versus `--yes` in the preserved-thinking probe**

`--dry-run` tells `drop_block_probe.py`, a Python script that replays captured Claude API requests to test preserved thinking (thinking blocks bound to their conversation, on models such as Claude Opus 5.5), to validate the capture and print its plan with no requests sent:

```text
python3 shared/preserved-thinking-migration/drop_block_probe.py captures/ --dry-run
```

Leaving off all flags also sends nothing; the script shows the plan and halts. Traffic goes out only when `--yes` is on the command line.